A system message carrying a "slow command" reminder, which asks the model to make slow commands finish sooner, helps when Claude Opus 5.6 spends a long time on tests, builds, and scripts. The application sends it each time a command runs longer than 15 seconds, with a cap of one reminder per minute. Every reminder that has been sent stays in the conversation history. The pattern is meant for tasks that involve long-running commands, in applications that call the Claude API directly.